**Briefing: what a plant learns at the end of Claude for Manufacturing onboarding**

The `onboarding` skill of the Claude for Manufacturing plugin closes with two reports: a list of what is missing, and a table of options for systems outside the supported connectors.

*The gaps list.* The skill describes this list as its most useful output. Each item still missing gets three things: what the item is, which skills are affected, and how each of those skills degrades. The content is generated from the degradation map in `reference/config-profile.md`. Claude is told to name every affected skill in that map and not to stop at the most affected one. A plant without a CMMS (maintenance system) connector, for example, should see `breakdown-diagnosis` listed and also the maintenance-work-orders-in-progress line of `daily-production-report`, among others.

*The connector options table.* Step 12 follows the gaps list and runs once. The plugin supports four connectors: Microsoft 365, Oracle NetSuite, Infor M3 and Autodesk Fusion. Every other system that the plant named in Step 1 is covered in a single table whose columns are System, What exists, Route and Next step. The procedure is kept in `reference/connector-options.md`.

*What the plant should not expect.* Onboarding reports options and never connects anything. It gives no setup steps for unsupported systems, attempts no connection and takes no credential, and connector auth is always initiated by the owner. The choice belongs to the plant, and the separate `custom-connector` skill does the work.

*Where the two reports meet.* Step 12 can be deferred. Saying "later" ends it, and each system then remains on the gaps list marked "connector options not reviewed".